Once a quarter, a sports analytics site builds season reports from match recaps that Claude wrote in weekly bulk runs. The developer never saved the recaps locally and planned to fetch them all at quarter's end. The ones from two months ago will not download.

Those runs used the Message Batches API, and batch processing stores request and response data for up to 29 days after batch creation. The clock starts at the batch's `created_at` time, not at `ended_at`, when processing finished. After 29 days the results are no longer available for download, so the old recaps have to be generated again in a new batch.

The fix is to treat the platform's storage as temporary. The weekly job should poll until processing has ended, retrieve the results, and write each recap to the site's own database under its `custom_id`.